**Changing the `action` of a Claude Tag Bundle Domain**

Three fields have to accompany a new `action` value on a Claude Tag Bundle Domain: `ports`, `methods`, and `path_patterns`. Otherwise the edit is partial, so omitted fields keep their values, including fields nested in `match`. The identifier of the Bundle Domain, a Bundle's allow or block entry, stays the same after the edit. In the beta Claude Tag API these rules belong to Update Bundle Domain.

```http
POST /v1/organizations/claude_tag/bundles/{bundle_id}/domains/{domain_id}
```